A former restaurant general manager has applied to be a counter assistant at Lena's deli. The same morning, someone she turned down last week has sent back a furious email. She wants to know how each should be handled.

Both go to the owner under the hiring-screener skill in Anthropic's Small Business plugin. Being overqualified, the skill says, is not a rejection reason on its own; it is a conversation. Claude is told to flag such an applicant for the owner instead of deciding the matter, so the former manager should reach Lena as a flagged name and not as a finished decline.

For an angry reply to a decline, Claude is told to draft nothing automatically. It shows the reply to the owner, and Lena decides whether to respond at all.